A developer who moves work from the Claude Messages API to Claude Managed Agents should not assume that an unset effort level behaves identically, because the two products have different defaults for some models. The location of the setting changes too. The Messages API reads token-spending effort from `output_config.effort` on each request, whereas Managed Agents takes `effort` from the agent's model object or from a session's model override.